Sofia has a meeting with Northwind tomorrow and has typed "help me prepare" into Claude Cowork, then deleted it, unsure how much to spell out. A good call prep prompt names the meeting, the sources and the parts of the sheet. With her working folder set to `Accounts / Northwind / calls`, she can copy this into Claude:

```
I'm meeting Northwind tomorrow. From the Salesforce record, the last three Gong transcripts, and the mutual action plan, write the prep sheet: where the deal is, what they care about, the two or three asks I should make on this call, and the likely objections with our response.
```

It lists three inputs and four outputs. It works with or without the Sales plugin, and Claude writes the resulting prep sheet back to the working folder.